# The shape of a List Models response in the Claude API

The Claude API's List Models method, `GET /v1/models`, tells a program which models are available for use in the API. In its beta form, each entry is a `BetaModelInfo` object, and models released more recently appear earlier in the list.

The response body is one JSON object with four top-level fields. The first, `data`, is the array of models. The other three, `first_id`, `has_more` and `last_id`, describe the page that `data` represents and support cursor pagination, in which the ID of a model marks a position in the list. An abbreviated example, with most per-model fields removed and placeholder values standing in for the cursors, looks like this:

```json
{
  "data": [
    {
      "id": "claude-opus-5-5",
      "display_name": "Claude Opus 5.5",
      "lifecycle": "active",
      "line": "opus",
      "type": "model"
    }
  ],
  "first_id": "first_id",
  "has_more": true,
  "last_id": "last_id"
}
```

The entry shown is Claude Opus 5.5. Its unique identifier is `claude-opus-5-5`, it belongs to the `opus` line, its lifecycle stage is `active`, and its object type is `model`, which is the type of every entry.

Each of the two ID fields pairs with a query parameter. `last_id` holds the ID of the final item in `data`, and sending it back as `after_id` retrieves the following page. `first_id` holds the ID of the opening item, and sending it as `before_id` retrieves the preceding page. Both are typed as a string or null, so a client has to allow for a missing value.

The boolean `has_more` reports whether additional results exist in the direction that the request was paging. After a request with `after_id` it refers to results further along, and after a request with `before_id` it refers to results further back.